**Q: My database tool sometimes returns surprising rows. With thinking enabled in the Claude API, will Claude reason over them before replying?**

That depends on interleaved thinking, the feature that lets Claude think between tool calls, including after it receives tool results. When it's active, Claude can think once your rows come back in the `tool_result`.

Without it, enabling thinking isn't enough. Claude thinks in the turn where it requests the tool, but its reply to the `tool_result` contains only text, and no additional thinking appears until the next `user` message.

Requests that use adaptive thinking get interleaved thinking automatically. With manual extended thinking, support depends on the model, so confirm it for the one you're calling.